A customer service agent at an outdoor gear retailer gets three messages before lunch. One buyer asks whether a jacket is still in stock, another asks why an order has not gone out, and a third wants to know where a parcel is. The retailer keeps all of this in ShipHero.

With the ShipHero MCP plugin from the Claude marketplace, the agent can put these questions to Claude, which is connected to the ShipHero account. The plugin supports looking up inventory by SKU, the product's stock identifier, which settles the jacket question. It supports reviewing unfulfilled orders and investigating holds, which addresses the delayed order. It also tracks shipments, which covers the parcel. Beyond these three cases, the same plugin lets the agent check purchase orders and returns in ShipHero.